Rate limits for a new Claude Platform on AWS organization begin at the Start tier. Check those limits before you shift production traffic to the organization, including when you're moving over from an existing Anthropic organization. If you need more, you can request higher limits in the Claude Console.